# Case study: an approval step makes a Claude Sonnet 5 triage agent more expensive

Consider an agent on the Claude Messages API that labels incoming issues with Claude Sonnet 5. It uses prompt caching, which stores the repeated front part of each request (the prefix) so that later turns read it at a low price instead of writing it again. The team chose the 5-minute cache duration. Then a reviewer began approving about one turn in ten, often after a long wait, and cost per session jumped.

**What went wrong.** An unrefreshed 5-minute entry does not outlast a long wait. When Anthropic tested this on October 20, 2026, with a 10,000-token system prompt on Claude Fable 5.1, Claude Opus 5.5, Claude Sonnet 5.5, and Claude Haiku 5.5, a request 8 minutes after the write found nothing to read and rewrote the prefix in all 12 trials.

**How large the effect is.** Anthropic's 20-issue triage job on Claude Sonnet 5 gave these costs per session:

| Turns paused | 5-minute cache | 1-hour cache |
| --- | --- | --- |
| None | $0.60 USD | $0.70 USD |
| 5% | $0.69 USD | $0.70 USD |
| 10% | $0.99 USD | $0.71 USD |

**Why the 5% row is even.** Those pauses happened to land on small prefixes, which are cheap to write again. The same schedule nearly tied on Claude Opus 5.5. A pause that lands on a large prefix costs more.

**Where the line falls.** Computed from each session's turn-by-turn context sizes, the median break-even share of paused turns was about 3.3% on Claude Sonnet 5, 3.1% to 3.2% on Claude Opus 5.5 (at `medium` and `high` effort), and about 3.1% on Claude Sonnet 5.5. One turn in ten is well past that, so the team switched to the 1-hour duration.